**Q: So I submitted a message batch from my TypeScript app, and I've been calling `retrieve` on it expecting to see the individual responses. Am I using the wrong method?**

Yes. In the Anthropic TypeScript SDK, `client.messages.batches.retrieve` returns the `MessageBatch` object. A batch's results come from a dedicated method, `client.messages.batches.results`, which takes the batch ID first and a parameters object second.

```
client.messages.batches.results(messageBatchID, { ...params }) -> MessageBatchIndividualResponse
// GET /v1/messages/batches/{message_batch_id}/results
```

Under the hood this is a GET request to the batch's path with `/results` appended. The type to look for in your code is `MessageBatchIndividualResponse`.